**When a Claude for Government domain fails to verify on the first try**

A first verification attempt that fails right after a DNS update can simply mean that the change has not propagated yet. The remedy in Claude for Government is for the tenant administrator to wait a short while and click **Verify now** again. Success does not end the record's job either: while the agency keeps using Claude for Government, it should leave the published DNS TXT record on the domain.